Spend on Claude Enterprise depends directly and significantly on which model users pick. It also depends on how much thinking they ask Claude to put into a response, because more thinking burns more tokens. That second control is the effort level. Routine work should run at a lower setting, and the Max setting should be kept for the most demanding tasks only.